A file listing for a Claude Managed Agents session contains more than the agent's output: the input files that you mounted appear in it too. A TypeScript loop that collects results from `client.beta.files.list` (beta, filtered by `scope_id`) therefore has to pass over entries that can't be downloaded. The property that tells them apart is `f.downloadable`, checked at the top of the loop.

```typescript
// files is the result of client.beta.files.list for the session
for (const f of files.data) {
  if (!f.downloadable) continue; // mounted files are listed as well
  const resp = await client.beta.files.download(f.id);
}
```